Someone setting up event notifications for Claude Managed Agents sessions has one required beta header to know. Webhooks, which deliver events like `session.status_idled` so that an application need not poll, have beta status on all models and on both supported platforms (the Claude API and Claude Platform on AWS). The header they require combines the product name with the date 2026-04-01 and is written `managed-agents-2026-04-01`.